**`created_at`, `archived_at` and `compartment_id` on a Workspace (Claude API)**

`created_at` and `archived_at` are given as timestamp strings in the example response of the Claude API's Update Workspace endpoint (`POST /v1/organizations/workspaces/{workspace_id}`), while `compartment_id` is a UUID-style string of hyphen-separated hexadecimal groups. This excerpt of the returned Workspace object shows all three:

```json
{
  "archived_at": "2024-11-01T23:59:27.427722Z",
  "compartment_id": "f8a7b6c5-4d3e-4f1a-8b9c-0d1e2f3a4b5c",
  "created_at": "2024-10-30T23:58:27.427722Z"
}
```

Each sample timestamp has a date, a `T`, a time with six fractional digits and a final `Z`.